# How to check Claude Office add-in sign-in traffic with a network capture

You can confirm for yourself where authorization codes and tokens travel when someone signs in to Claude for Excel, PowerPoint, Word or Outlook. Start a network capture on a test machine, run each sign-in flow you use, and compare the traffic with these expectations.

1. **Read the redirect query strings.** A request to `pivot.claude.ai/auth/callback` should carry either `code` and `state` or `admin_consent` and `tenant`. Authorizing an MCP connector redirects to `pivot.claude.ai/auth/gateway-callback` with `code` and `state`. You should find no `access_token` parameter on any of them. Here `code` is a one-time authorization code and `state` is a random value the add-in generated beforehand.

2. **Find the code exchange.** Look for the `POST` that trades the code for tokens. It starts in the add-in frame. Its destination is `oauth2.googleapis.com` for Vertex AI, or the connector's authorization server for an MCP connector. It includes `client_secret` or `code_verifier`. Search your requests to `pivot.claude.ai` for that value, and expect no match.

3. **Sign in with a Claude account.** This flow uses the OAuth 2.0 device authorization grant (RFC 8628): the task pane shows a one-time code from `claude.ai`, you approve in the browser, and the add-in fetches access and refresh tokens from the `claude.ai` token endpoint with nothing to paste back. The capture should show the add-in frame calling these two paths, with no request to `pivot.claude.ai/auth/callback`:

```text
claude.ai/v1/oauth/device_authorization
claude.ai/v1/oauth/token
```

4. **Follow the Microsoft Graph calls.** They should go straight to `graph.microsoft.com`. The bearer token on them was issued by `login.microsoftonline.com` and doesn't pass through an Anthropic domain.